A wine distributor runs its stock-lookup MCP server near a Kubernetes cluster, and the developer has started hand-writing manifests for the pieces that would connect Claude to it. That work is unnecessary. MCP tunnels on Claude Platform, a research preview that requires requesting access, come with an Anthropic Helm chart that installs the tunnel stack as a single Deployment and attaches it to a tunnel.

With `values.yaml` filled in, one command installs chart version 2.1.0 as release `mcp-tunnel` and creates the namespace:

```bash
helm install mcp-tunnel \
  oci://us-docker.pkg.dev/anthropic-public-registry/charts/mcp-tunnel \
  --version 2.1.0 \
  --namespace mcp-tunnel --create-namespace \
  -f values.yaml
```

The same line serves both setups. Programmatic access (Workload Identity Federation) and manual provisioning (`setup.enabled: false`, with credentials supplied as Kubernetes Secrets) differ in their preparation and in what `values.yaml` contains, while the install command stays unchanged.